**What Claude sees of a Claude Code hook's output**

Hook output in Claude Code is mostly not saved to the main context window unless the hook's configuration explicitly returns it. Anthropic's June 18, 2026 article "Steering Claude Code" gave an example: if a hook on the `PreCompact` event backs up chat history to another file before compaction, Claude won't know which file holds that history. One kind of output is kept, though. A blocking hook's standard error is saved in context so that Claude knows why the call was denied.